**`usage.list_cost` plus at least one cent**

`usage.list_cost` (`usage.listCost` in Java and PHP, `Usage.ListCost` in C# and Go) reports a Claude Managed Agents (beta) session's consumed cost at list rates, rounded to whole cents. It is the right starting point for a new `max_list_cost` on a session paused at its budget, because consumption usually ends a fraction beyond the old cap. Add one cent or more. The rounded figure can be slightly lower than the exact cost that the check uses, and the new cap has to be strictly greater than that exact cost.